A new engineer at an insurance firm asks in a planning meeting why releases keep slipping behind emergency fixes. A veteran shrugs and says it has always been this way. The newcomer wonders whether the shrug is one tired person or something wider.

Anthropic's Code Modernization Playbook argues that it is wider. In the guide's account, the burden of maintaining old code creates a vicious cycle in which innovation becomes nearly impossible, because teams are constantly fighting fires rather than shipping new features. Burnout accelerates as talented engineers lose motivation on outdated systems that offer little opportunity for professional growth or creative problem-solving. The playbook says the psychological impact reaches past individual contributors to entire teams, producing a culture of resignation where "that's just how things work here" becomes the default response to systemic inefficiencies.